**Decision Guide: Matching a Payer's Need to What Anthropic Says Claude Does**

A healthcare payer, meaning an organization such as an insurer or health plan that pays for medical care, can compare its priorities with the three uses listed on Anthropic's contact-sales page for healthcare administration. That page asks visitors to describe their use case, so it helps to know which of the listed uses a project falls under.

*Is the main concern spending on general and administrative (G&A) work?* Cost reduction on G&A tasks is one of the things Anthropic says Claude helps payers achieve.

*Does the project center on a complicated, multi-step process?* The page states that Claude helps payers "build agents for complex workflows." Agents are AI systems that perform a sequence of steps toward a goal.

*Is aging software the obstacle?* Anthropic also lists modernizing legacy systems, the older technology a business continues to run, among the jobs Claude helps payers with.

Whichever question fits, Anthropic attaches the same description of the underlying technology. In its words, the help is "powered by AI aligned with your organization's values and compliance requirements." This alignment is Anthropic's own characterization of Claude on the sales page, addressed to the prospective customer.

A payer whose need matches legacy modernization, agent building or G&A cost reduction can find the page at claude.com/contact-sales/healthcare-administration, where the prompt reads "Tell us about your use case."